**Finding what users `@`-mention in Claude Code, and whether it worked**

To see whether people point Claude Code at files, directories, agents, MCP resources, or their other Claude Code sessions, group OpenTelemetry events by the kind of mention. Those five kinds appear as `"file"`, `"directory"`, `"agent"`, `"mcp_resource"`, and `"peer"`, with the last one available from Claude Code v2.1.232 onward. They are the values of the `mention_type` attribute. To separate resolved mentions from failed ones, filter on `"true"` or `"false"` in the `success` attribute. Both attributes belong to the `claude_code.at_mention` event.